`duration_ms` is a field that Claude Code 2.1.119 (April 23, 2026) added to the input of two hook events, `PostToolUse` and `PostToolUseFailure`. It reported the tool's execution time. Two things were excluded from the value: time spent on permission prompts and time spent in PreToolUse hooks. The field therefore reflected the tool run and left out those earlier steps.